For AI-powered scanning of code for security vulnerabilities, the Claude marketplace lists a plugin that relies on Black Duck Signal for its analysis. Anyone using it should know that scanned source content is sent to Black Duck's remote analysis endpoint to be processed. The plugin is named Black Duck Security Scanner, and its marketplace page carries an "Add to Claude" link.